# Questions and Answers on Claude Code Command Aliases

An alias is a second name for the same command. Several Claude Code commands have one or more.

**What do `/reset` and `/new` do?**
Both are aliases of `/clear [name]`, which begins a new conversation with empty context. The earlier conversation is not lost. `/resume` brings it back, and inside the same Claude Code process the rewind menu's previous-session entry can restore it. An argument, as in `/clear login-fix`, labels that previous conversation in the `/resume` picker.

**Does `/share` send my conversation right away?**
No. `/share` is the alias of `/bug [report]`, used to report a bug or share your conversation. You first decide how much session history to include, then confirm on a consent screen.

**Where does the shared report go?**
It goes to Anthropic if you are signed in to Anthropic on a first-party connection. With a third-party provider, or with no Anthropic credentials, Claude Code saves a local archive under `~/.claude/feedback-bundles/`, and forwarding it is up to you.

**Is `/settings` different from `/config`?**
They are the same command, and it opens the Settings interface for adjusting preferences. To set a value directly, supply `key=value` pairs:

```
/config theme=dark
/config model=sonnet
/config verbose=true
```

The accepted keys are listed by `/config --help`.

**How do I read the release notes?**
Run `/release-notes`, the alias of `/changelog`. It lets you browse and search the notes for each version and requires Claude Code v2.1.345 or later.